**Q: Which Fullstory connector tools build things, and which ones calculate results?**

The Fullstory connector's listing on the Claude marketplace shows ten tools with build or compute names. Six begin with `build_`: `build_dashboard`, `build_funnel`, `build_journey`, `build_metric`, `build_multi_metric` and `build_segment`. Four begin with `compute_`: `compute_dashboard`, `compute_funnel`, `compute_journey` and `compute_metric`. Dashboards, funnels, journeys and metrics each have both a build tool and a compute tool in that list. These names line up with what the listing says Claude can do: build segments, metrics and funnels in your own words, and compute results on demand.